**Test plan: automated checks for tools that carry `input_examples`**

*Subject.* On the Claude API, a tool definition may hold an `input_examples` array of sample inputs that show Claude how to call the tool. This plan lists what a test suite should verify about such definitions. The fixture is a weather tool:

```json
{
  "name": "get_weather",
  "description": "Get the current weather for a location",
  "input_schema": {
    "type": "object",
    "properties": {"location": {"type": "string"}, "unit": {"type": "string", "enum": ["celsius", "fahrenheit"]}},
    "required": ["location"]
  },
  "input_examples": [{"location": "San Francisco, CA", "unit": "fahrenheit"}, {"location": "New York, NY"}]
}
```

*Test 1: every example conforms to `input_schema`.* Both fixture examples pass. The San Francisco one supplies `unit` with a value from the `enum`, and the New York one omits `unit`, which is allowed because only `location` is required. An example with `"unit": "kelvin"` must fail the test.

*Why Test 1 runs locally.* A successful API call is no proof that the examples are valid. The API usually rejects a bad example with a 400, yet it does not always check. A schema that uses `pattern` is one case in which the check may not happen.

*Test 2: the field appears only on tool kinds that support it.* User-defined tools such as `get_weather` qualify, and so do Anthropic-defined client tools. The test fails if examples are attached to a server tool, the computer use toolset or the browser use toolset.

*Not tested: beta opt-in.* The field is a plain part of a normal `tools` entry. It calls for neither a beta header nor a beta namespace, so the suite has nothing to assert there.